**Questions and answers: sending your own HTTP headers from the Anthropic C# SDK**

*Can `ExtraHeaders` go in the client's object initializer?*

No. The line `new AnthropicClient { ExtraHeaders = ... }` fails to compile. `ExtraHeaders` belongs to `ClientOptions`, the settings object that the `AnthropicClient` constructor accepts, and it can also be changed through `WithOptions`.

*What does the working form look like?*

Build a `ClientOptions` with a dictionary of header names and values. This program imports `Anthropic.Core` alongside the other namespaces:

```csharp
using System.Collections.Generic;
using Anthropic;
using Anthropic.Core;
using Anthropic.Models.Messages;

AnthropicClient client = new(new ClientOptions
{
    ExtraHeaders = new Dictionary<string, string> { ["anthropic-workspace-id"] = "wrkspc_..." },
});
```

*Which Claude API calls carry the header?*

All of the requests made from that client carry it.

*Is there a way to use a different value for some calls only?*

Yes. `WithOptions` returns a copy of the client, configured by a function that receives the current options and returns new ones:

```csharp
var otherWorkspace = client.WithOptions(options => options with
{
    ExtraHeaders = new Dictionary<string, string> { ["anthropic-workspace-id"] = "wrkspc_other" },
});
```

Requests through `otherWorkspace.Messages.Create(...)` send `wrkspc_other`. The `client` variable still points to the original, whose headers have not changed.

*Would the `ANTHROPIC_WORKSPACE_ID` variable save writing this code?*

Not for a client that authenticates with an API key. In that case setting `ANTHROPIC_WORKSPACE_ID` produces no header on the request. To send `anthropic-workspace-id` with an API key, put it in `ClientOptions.ExtraHeaders` or in a `WithOptions` copy, as the two snippets above do.